A streaming refusal is the early end of a Claude response that happens when a safety classifier, checking the output as it streams, finds a possible policy violation. The behavior is always on, for the Messages API and for Managed Agents alike. In the Messages API the result is a stream that closes with `stop_reason` `"refusal"`. In Managed Agents, where streaming refusals are in beta on the Claude API and Claude Platform on AWS, the refused turn ends and the session goes idle.